The Levels connector gives a Claude user two ways to log a meal. In the first, the user describes the meal and Levels identifies the foods and macros in it. In the second, the user logs a past meal again, item for item. Levels is a service that connects food logs with a continuous glucose monitor and lab results, and the connector is listed in the Claude marketplace.